Getting a final `text` answer after Claude calls a function in the developer's application takes a second Claude Messages API request. It repeats the same `tools` and extends the conversation by two messages: Claude's earlier content under the assistant role, then the function's output under the user role. A Python SDK version, where `tool_use` is Claude's call:

```python
messages += [
    {"role": "assistant", "content": response.content},
    {"role": "user", "content": [
        {"type": "tool_result", "tool_use_id": tool_use.id,
         "content": "15 degrees Celsius, partly cloudy"}
    ]},
]
followup = client.messages.create(
    model="claude-opus-5-6", max_tokens=1024, tools=tools, messages=messages
)
final_text = next(block for block in followup.content if block.type == "text")
```

The block that carries the output is the `tool_result`.